**If Bedrock speaks Anthropic's Messages API, doesn't Anthropic operate it?**

*The request format matches the Claude API, so I guessed Anthropic engineers were running the servers behind it.*

A matching API shape doesn't mean a matching operator. Claude in Amazon Bedrock, on the `bedrock-mantle` endpoint, runs on infrastructure that AWS manages. It has zero operator access, which means that Anthropic personnel have no access to the inference infrastructure.

Both properties hold together. You write requests in the same Messages API shape that you use with the Claude API, and you can build sensitive applications entirely inside the AWS security boundary.